A controls engineer joins a stamping plant and finds that the ERP reaches Claude through a nightly file drop. She wants to know why nobody built something live, and the person who set it up has moved to another site.

The custom-connector skill in Anthropic's Claude for Manufacturing plugin plans for this reader. The skill works down a seven-tier access ladder: vendor MCP, community MCP, API wrapper, read-only database view, Zapier bridge, screen automation and scheduled export. At Step 5 it tells Claude to record which tier was picked, why, and what was ruled out on what evidence. The record is kept in the connection plan, `connector-output/connection-plan.html`.

In the skill's words, "The decision record matters more than the code." It is what the next engineer reads, and it stops the same question from being re-litigated three months later.